**Adding values to the `anthropic-beta` header for a Bedrock memory store lookup**

Up to three things make up the `anthropic-beta` header when the Anthropic Terraform provider, currently a public beta, retrieves an Amazon Bedrock container for agent memories with `anthropic_beta_bedrock_memory_store`. One is `managed-agents-2026-04-01`, which goes out every time. Another is whatever is set in the provider's `betas`. The third is a list of strings set on the data source itself, and that comes from its one optional argument, also named `betas`.